**Q:** If our internal turnaround target is shorter than the legal deadline, does the dsar-response skill work to ours? I believe it does.

**A:** It does, provided the target is recorded in the plugin's configuration. The dsar-response skill in Anthropic's claude-for-legal privacy-legal plugin looks at the `## DSAR process` section of `~/.claude/plugins/config/claude-for-legal/privacy-legal/CLAUDE.md`. When that section records an internal SLA (the team's own response-time commitment) that is tighter than the legal deadline for a Data Subject Access Request (DSAR), the skill uses the internal SLA. It also notes the legal deadline as the backstop.